# Briefing: rate limits, retries and webhooks in Zoom integrations

**Subject.** This briefing covers the traffic-related advice in the REST API preflight runbook of the partner-built Zoom plugin, which lives in Anthropic's knowledge-work-plugins repository.

**Position in the checklist.** The runbook begins with auth flow and endpoint, then scope and account context, then ID semantics. Pagination and rate limits come fourth, and webhook-driven workflows fifth. Quick probes follow as the sixth check, and after them come a fast decision tree and a list of common integration mixups.

**Pagination.** Where it applies, the client has to handle `next_page_token`.

**Retries.** A 429 or a transient 5xx response should be retried. The runbook's minimal policy uses exponential backoff with jitter, and retry headers are to be respected whenever they are provided. Endpoints that carry high volume belong behind queue or batch workers.

**Webhooks.** This check is conditional on the pipeline being event-driven. In that case the runbook advises validating webhook signatures and validating retry behavior. The receiver should respond quickly and do its processing asynchronously.

**Diagnosis.** In the decision tree, spikes of 429 responses are attributed to a missing backoff or queue strategy, which ties that symptom to the retry policy above. The tree's other two branches lead elsewhere. A 401 or invalid-token error is traced to a wrong OAuth flow, an expired token or a scope mismatch. Behavior resembling a 404 is traced to a wrong endpoint path or version, or to a wrong resource ID.